**Timeline of a Clinical Trial Forecast run**

Clinical Trial Forecast is Anthropic's skill for estimating, in Claude Science, the probability that a registered trial meets its goal. A run unfolds in this order.

**The request.** The user opens a session with Delegation on and sends a filled-in template. Its run settings give the run folder, the size, the files, the data access allowed and the concurrency, which is at most 8 helpers at once, or 16 at full size. The template also carries the trial's NCT id, optional confidential background and the question, broken into the goal, what counts as success, the decision the forecast informs and the audience.

**The first minutes.** When the app asks for the run folder, the user chooses Read & write. The README recommends staying close at this stage and declining any unexpected folder or website, since a files-only run needs neither.

**The five phases.** Registry, Trial cards, Research, Model and Report follow in that order. Each step goes to a separate sub-agent (a helper), so no agent is the checker of its own work.

**The results.** Files are written to `outputs/deliverables/`:

- `forecast_summary.json` states the probability of success together with its Monte Carlo error, the amount the number shifts from simulation noise alone.
- `forecast_report.md` and its `.html` version contain the report with numbered sources.
- `forecast_claim_ledger.md` pairs every headline claim with its checker's verdict.
- `model/` keeps the model's inputs, the code an agent wrote, its results and the critiques.